Repeated 429s with `retry-after: 1` from a Compliance API endpoint for cloud-run sessions call for exponential backoff, because one second is only the shortest permitted wait. The true reset time is not in that header, and the `anthropic-ratelimit-*` headers, if present, cannot supply it since they report on the shared limit. This is how the remote session endpoints' second request budget signals that it is exhausted.